Cache writes and cache reads sit on opposite sides of Claude Sonnet 4.6's $3 per million token (MTok) base input price. A 5-minute cache write is billed at $3.75 / MTok and a 1-hour cache write at $6 / MTok, so storing tokens with prompt caching carries a premium over sending them as ordinary input. Reading them back from the cache is billed at $0.30 / MTok on this model.